`tunnel_domain`, a proxy setting for MCP tunnels on Claude Platform (research preview), must equal the domain assigned to the tunnel, exactly as the tunnel detail page shows it. A mismatch makes the proxy log `no route for host`. The same message appears when `config.yaml` was edited and the proxy was never restarted. Set the value to the exact domain, then restart:

```bash
docker compose restart mcp-proxy
```